# Worked example: making progress on the On-Call Kit without admin rights

Consider an engineer whose company is on a Claude Team plan and who holds no admin role. She wants to try Anthropic's On-Call Kit (anthropics/oncall-kit), which relies on Claude Tag, meaning @Claude living in Slack channels. Claude Tag is offered on Team and Enterprise plans, so her plan qualifies.

She has sent her provisioning request to the Claude org Owner and is waiting for a reply. The wait does not block the early work: she opens a local Claude Code session in the repo and runs the kit's setup Phases 0–3, none of which need Claude Tag to be provisioned.

Once the app is installed in the Slack workspace, she brings Claude into the on-call channel herself:

```
/invite @Claude
```

She repeats the command in each alert channel that she wants watched. Managing routines also needs no admin, since a team member can create, list, edit and disable them in the channel. To see the current ones, she asks "what routines are set up here?"

A colleague suggests discussing an alert with Claude in a direct message. She keeps the discussion in the on-call channel, as the kit advises. A DM would run on the colleague's own claude.ai seat with that seat's limits, and it would not use the channel's setup. The connections and the audit trail are in the channel.